An edit that keeps a file at exactly the same size can go unnoticed when changed modules of an uplift are being identified, until a write during the session or a test run in that module reveals it. The cause is the method: the working copy and the legacy tree are matched by file name and size through the file API, with no program executed in either one. That limit belongs to the live progress pane, an early-access feature of the Code Modernization plugin.